Price checks for a used-bookstore agent involve fetching listings from several marketplaces with shell commands. Each fetch mostly waits on the network, and the owner's developer sees the fetches run strictly one after another.

The `ant` CLI worker for self-hosted Claude Managed Agents (beta) behaves this way by default. `--max-concurrent-calls` sets how many tool calls of a session can run at the same time, and its default of `1` means one call at a time. A higher value lets calls run concurrently, under the same rules as in the SDK:

```bash
ant beta:worker poll --max-concurrent-calls 5
```

To remove the cap entirely, set the flag to `-1`. One exception matters: when `ant beta:worker poll` hands work items to an `--on-work` script, it ignores this flag. In that setup, pass it to the `ant beta:worker run` command that the script starts.